`REVIEW.md` can list paths and finding categories where Claude Code's Code Review should skip findings. Common candidates are generated code, lockfiles, vendored dependencies and anything CI already enforces, like linting or spellcheck. A path that merits only some review can get a higher bar instead: "in `scripts/`, only report if near-certain and severe." Some `REVIEW.md` instructions need the root file on a protected default branch.

```markdown
## Do not report

- Anything CI already enforces: lint, formatting, type errors
- Generated files under `src/gen/` and any `*.lock` file
```